**Starting folder of managed configuration helpers**

The credential, client-secret, headers and environment helpers set in managed configuration got a fixed starting folder in Claude Desktop v5.1231.0 (2026-11-10), on third-party (3P) deployments. They were changed to start in `/` on macOS and Linux and in `System32` on Windows. A helper that reads or writes a file by a relative path must therefore use the file's full path.